An MCP (Model Context Protocol) server asking a client to sample an LLM SHOULD either leave out its request for attached server context or set it to `"none"`. The exception is a client that declares `ClientCapabilities.sampling.context`, the only case in which servers SHOULD use the other options. Those options, `"thisServer"` and `"allServers"` for `includeContext` in `sampling/createMessage`, have been deprecated since protocol version 2025-11-25 under SEP-2596. Their removal will come no later than that of Sampling itself, which SEP-2577 deprecates.